**Q: MCP icon dimensions: numbers or strings? And what about an SVG?**

Strings, in an array. In the Model Context Protocol (MCP) 2026-07-28 schema, the `Icon` type has an optional `sizes` field listing the sizes at which the icon can be used. Each string should be in WxH format, such as `"48x48"` or `"96x96"`, or be `"any"` for scalable formats like SVG.

```json
{
  "src": "https://example.com/icon.png",
  "sizes": ["48x48", "96x96"]
}
```

An SVG icon would use `"sizes": ["any"]`. If `sizes` is not provided, the client should assume that the icon can be used at any size. Clients that consume SVG icons SHOULD take appropriate precautions, since SVGs can contain executable JavaScript.